Five tools appear on the Claude marketplace page for one connector: `discover`, `describe`, `display_widget`, and a pair whose names share a stem, `dispatch` and `dispatch_readonly`. This set belongs to the Salesforce connector on claude.com, which the marketplace listing describes as the Salesforce MCP Server for accessing Customer 360 data and Salesforce capabilities.